**How the Dropbox connector for Claude handles permissions**

The Dropbox connector for Claude, which links a user's Dropbox files directly to Claude, follows the permissions already set in Dropbox. Its Claude marketplace listing says: "It respects your existing Dropbox permissions, and Claude only works with files you already have access to." The user's own access in Dropbox therefore sets the boundary for the files Claude works with through the connector.